# Questions and answers about multiplayer agents

These answers follow the Claude Academy course *Building Effective Human-Agent Teams*.

**What is a multiplayer agent?**
It is an AI agent that operates as itself instead of serving as an extension of a single user. The opposite case, an agent that extends one person, is called a single-player agent.

**Which capabilities set it apart from single-player AI?**
There are three. A multiplayer agent has an identity of its own, a memory of its own, and context that it can share across the team or with other agents.

**Why do those capabilities matter?**
They are what allow people and agents to work together on a shared goal.

**Is identity really that important?**
Identity is one key distinction between the two kinds of agent. Acting as itself has a practical result for the people involved: they get to choose, as a team, what the agent can access and which tools it may use.

**Who sets a multiplayer agent's access, then?**
The team can. Because the agent is not operating as any individual member, its access and its tools can be a group decision.

**Is its context only for human teammates?**
No. A multiplayer agent's context can be shared with other agents as well as across the human team.